Can `claude-opus-5` give guidance to a Claude Opus 5.6 or Claude Fable 5 executor? Yes, the Claude API's beta advisor tool accepts both pairs. The executor is the model doing the work and the advisor is the one it consults, and five models can fill either role for one another: Claude Mythos 5, Fable 5, Opus 5.6, Opus 5.5 and Opus 5. An executor from that group rejects every Opus 4.x, Sonnet and Haiku model as its advisor.

```python
# Python: valid when the request's top-level model is claude-opus-5-6 or claude-fable-5
tools = [
    {
        "type": "advisor_20260301",
        "name": "advisor",
        "model": "claude-opus-5",
    }
]
```